Facing a shortlist of language models, a technical lead wants to see how another team with a complicated product made its choice. Advolve, a digital marketing automation company, picked Claude after evaluating multiple AI models. Co-founder João Sobreira described the main challenge as creating "a complex system connecting multiple software, platforms, and data inputs—way beyond human capabilities." From that came three needs: robust validation mechanisms, reliable support for code generation, and the ability to write effective creative text for copywriting. Advolve compared the candidates through LLM evaluator testing. Sobreira reported the outcome this way: "Claude consistently outperformed alternatives in our LLM evaluator testing." The claim is Sobreira's and describes Advolve's own tests.